**An older single sign-on setup for the gateway**

Rahul inherited a Claude Desktop deployment at an insurance broker. Staff sign in through the company identity provider to reach a gateway, and he has heard that the setup is outdated. Some laptops run old releases, so he worries about a cut-off.

His Claude Desktop on 3P (third-party mode) configuration uses the `gateway` provider with `inferenceCredentialKind: "interactive"` together with `inferenceGatewayOidc` ("Gateway SSO IdP (OIDC)"). The first key selects the credential source. That combination is deprecated in favor of `"external-idp"`.

Nothing breaks today. The original combination keeps working, because `"interactive"` with `inferenceGatewayOidc` is read as `"external-idp"`, and no end date has been set. Rahul should wait until every desktop in the fleet is on a release that reads the new value, then change `inferenceCredentialKind` to `"external-idp"`.